**Why a custom report may differ from the totals in claude.ai**

A Claude Enterprise organization can fetch usage and cost by project tag from its own systems. When comparing such a report with claude.ai, remember that the totals there also count tags on chats and sessions, which a custom report can be made to include. The claude.ai view is opened from **Organization settings** and grouped by a tag key such as `cost_code`. It is the spend by project or tag page, `https://claude.ai/admin-settings/usage/projects`.